**Why Claude might confuse 20 pages of records with its instructions**

Suppose an analyst writes a prompt that asks Claude for a decision report, pastes in 20 pages of sales records, and follows them with five numbered steps. All of it arrives as unmarked text. In that situation Claude might find it hard to tell which lines are directions to follow and which lines are data to examine. What the prompt lacks is clear boundaries around the inserted data, and XML tags (named markers in angle brackets placed before and after a block of content) are a simple way to provide them.